**Q: What should I type to try out the Microsoft Docs plugin for Claude?**

The plugin's marketplace listing suggests four prompts:

- "How does Cosmos DB partitioning work?"
- "Find the quickstart guide for Azure Functions in Python"
- "Show me code samples for the Azure Blob Storage SDK in C#"
- "Verify that the method HttpClient.GetStringAsync exists in .NET 8"

They cover a conceptual question, a request for a quickstart guide, a request for code samples in a named language, and a check that a method exists in a given .NET version. The Microsoft Docs plugin connects Claude to official Microsoft documentation on learn.microsoft.com for requests like these.